**How to set up a CRM-based sales report in Claude.ai**

Claude in Claude.ai can pull live metrics from a connected CRM (customer relationship management system), analyze the trends, and combine them with what you tell it about your business. A full sales report takes minutes this way, and you do no data formatting by hand. These steps use HubSpot.

1. **Turn on the connector.** A connector links Claude to one of your tools. Open Settings > Capabilities, find the HubSpot connector and enable it. Claude can then read your sales data and fetch metrics whenever you ask, so you do not need to export files or copy numbers into the chat.

2. **Supply what HubSpot doesn't hold.** Add any context the CRM does not capture, for example a Q4 sales goals document uploaded as a file. This helps Claude tailor the analysis to your business.

3. **Write the request.** State the timeframe, the metrics and the segments to analyze. Say who will read the report, and list the questions it has to answer. For example:

> I need a Q4 sales report for our exec team meeting next week. Pull October through December from HubSpot. Show total revenue vs Q3: how much did we grow, and was it from more deals or bigger deals? Break it down by Enterprise, Mid-Market and SMB, with revenue, number of deals and win rate for each. Tell me what's working and what needs to change.

In this prompt, October through December is the timeframe and the exec team is the audience. Revenue, deal count and win rate are the metrics, the three customer tiers are the segments, and "more deals or bigger deals" is a specific question for the report to settle.